"Check the new CA" is the second step in switching a Claude Enterprise MCP tunnel to a certificate authority (CA) that setup added, and it starts once the install serves the new certificate. You print the install's CA fingerprint, and an Owner or Primary Owner compares it with the CA that setup added. When the two differ, revoke nothing and replace the CA that setup created. Research preview tunnels can use this step on release 3.0.0 or later only.